**Is the date in `wait_20261101` something I'm supposed to change?** Setting up async tools on the Claude Messages API. What's the smallest valid entry for the wait tool?

Leave the string alone. Both values are fixed: `type` is always `wait_20261101`, and `name` is always `wait`. The smallest entry in `tools` is:

```json
{ "type": "wait_20261101", "name": "wait" }
```

This is the tool Claude calls when it has nothing to do or say until a slow call's result arrives. Two optional properties can be added: `max_wait_seconds`, the longest that one wait can last, and `cache_control`, which works as on any tool. Other optional tool properties return a 400 error. So does sending the wait tool to a model older than Claude Opus 4.8. Async tools need no beta header of their own.